An application moving from the Claude API to a cloud platform may need to know whether a fixed thinking budget remains available. On Google Cloud, both versions of Claude Models, Google managed and Anthropic managed, have it as stable. So do Amazon Bedrock, Amazon Bedrock (bedrock-runtime), Claude Platform on AWS and Microsoft Foundry, matching the stable status on the Claude API itself. The feature in question is extended thinking, configured with `budget_tokens`. It is deprecated and applies only to earlier Claude models such as `claude-opus-4-6`.